**Cosine distance**

Cosine distance is calculated as (1 - cosine similarity), where cosine similarity is the cosine of the angle between two embedding vectors. The term appears often in vector database documentation, as Claude Academy's "Building with the Claude API" course points out in its lesson on retrieval-augmented generation (RAG). Values close to 0 mean high similarity, and larger values mean less similarity. That direction is the reverse of cosine similarity, where a value close to 1 marks a strong match.